The `id` inside a `model` object determines what happens to an unstated effort level when a Claude Managed Agents agent is updated with `POST /v1/agents/{id}`. If the `id` equals the stored one and `effort` is omitted, the stored level stays. If the `id` names a different model and `effort` is omitted, the level resets to that new model's default. A developer who changes models and wants a specific level writes it in the same object:

```json
{"model": {"id": "claude-opus-5-6", "effort": "high"}}
```